**Where did that `temperature` field come from?**

*Logged an outgoing Claude API call to Claude Opus 4.6 and it contains `temperature`. Nobody here wrote that. Is it harmless? We rely on the watermark.*

It deserves attention. A framework or client library might set the sampling parameters `temperature`, `top_p`, or `top_k` on your behalf, which is why the request body actually sent is the thing to inspect rather than only your own code.

On Claude Opus 4.6, a non-default value for any of the three means the output might lack Anthropic's text watermark, the marking on text from supported Claude models. That also holds for Claude Sonnet 4.6, Claude Opus 4.5, Claude Sonnet 4.5, Claude Haiku 4.5, and Claude Opus 3 (model access on request). Look for `top_p` and `top_k` in that log too, and remove whichever appear.